Claude Managed Agents (beta), the feature for building autonomous agents, accepts six Claude 4-series models. Four of them are Opus: `claude-opus-4-8`, `claude-opus-4-7`, `claude-opus-4-6` and `claude-opus-4-5-20251101`. Sonnet contributes `claude-sonnet-4-6`, and Haiku contributes `claude-haiku-4-5-20251001`. Two of these six IDs end in an eight-digit suffix, while the remaining four do not.